"Connect your apps to an artifact" and "Store data in an artifact" are two capabilities of Claude artifacts, the dashboards, documents, small interactive tools, and similar items that Claude makes beside a conversation. Each capability is available on five of Claude's six plans: Pro, Max, Ultra, Team, and Enterprise. Neither one is available on the Free plan, although Free users can still create artifacts in a chat.